# Decision guide: will changing effort level in Claude Code cost a cache miss?

A cache miss in Claude Code means the API reprocesses conversation content that it would otherwise read from the prompt cache. Whether a mid-session change of effort level causes one depends first on the model and then on the setup.

**Question 1: Which model is the session using?**

On most models, the request after an effort change reads the entire conversation history with no cache hits. While the cache is still warm, meaning it hasn't expired, Claude Code asks you to confirm before making the change. On these models, set the level at the top of the session.

A specific group can keep the cache: Fable 5.1 and later, Opus 5.5 and later, Sonnet 5.5 and later, and Haiku 5.5. If your model is in this group, continue.

**Question 2: How is Claude Code set up?**

| Setup | Result of an effort change |
| - | - |
| API key or Claude subscription | By default the cache is kept, and the new level applies with no confirmation |
| Amazon Bedrock, Google Cloud's Agent Platform, or a Claude apps gateway | Keeping the cache requires Claude Code v2.1.347 or later |
| `CLAUDE_CODE_DISABLE_EXPERIMENTAL_BETAS` is set, or the organization has a HIPAA configuration | The next request has no cache hits |

**Applying the guide.** A developer on a Claude subscription running Sonnet 5.5 can raise effort for a hard debugging step without a prompt and without losing cached context. A colleague running Sonnet 5.5 through Amazon Bedrock should first confirm that Claude Code is at v2.1.347 or later. If the subscription user sets `CLAUDE_CODE_DISABLE_EXPERIMENTAL_BETAS`, the same adjustment produces an uncached request.